**Lab exercise: turn on single sign-on and break it twice**

*Prerequisites.* You need a self-hosted Claude Managed Agents server (your Anthropic account team grants access to the product) and an OpenID Connect (OIDC) identity provider whose issuer URL belongs to your organization alone. Out of the box, the server takes a single credential, the shared server API key. By the end of this lab it also takes provider-issued tokens.

*Part 1: configure.* In the provider, register the server as an API named `api://cma-server` so that clients can request tokens for it. Put this in the server's settings file, then restart every server:

```yaml
auth:
  issuers:
    - name: okta
      issuer_url: https://login.example.com/oauth2/default
      audiences: [api://cma-server]
      roles:
        - group: cma-admins
          role: admin
```

Decode one of your tokens and compare. Its `iss` claim must be identical to `issuer_url`, and its `aud` claim must hold a value from `audiences`. Settle on `name` now: it appears in log lines and becomes part of the recorded creator of every resource, so it should stay fixed once resources exist.

*Part 2: succeed.* As a member of `cma-admins`, call any route that takes the server API key, with the header `Authorization: Bearer <token>`. Find the log line showing `auth=oidc`, the name `okta`, and your subject after `sub=`.

*Part 3: fail a check.* Send a token that was issued for an audience missing from `audiences`. Expect a `401`, search the log for `oidc token`, and write down the reason on that line.

*Part 4: hold no role.* Have a colleague outside `cma-admins` send a valid token. Expect a `403` and the log text `token holds no role`, which means that no group in the token matched a `roles` entry.